Nobody at a four-person wedding photography startup wants to look after servers. The founders plan an agent that drafts shot lists and timelines for couples, and they would like to hand off as much of the machinery as possible, including the place where the agent runs.

Claude Managed Agents is the build path for that goal. Anthropic hosts three things: the agent loop (the cycle that carries the agent through a task), tool execution, and the runtime. No other Claude build path offloads as much of the implementation.

The alternatives leave more with the startup. The Claude Agent SDK supplies the loop and tool execution, but the founders would still operate the process. On the Messages API they would write the loop and run their own tools and infrastructure. The paths trade control against offloaded work, and these founders choose the end where Anthropic does the hosting.